An assistant that reads web pages through Anthropic's infrastructure and executes shell commands through your code can get both abilities from one Claude API request. The server side is declared as:

```json
{"type": "web_fetch_20250910", "name": "web_fetch", "max_uses": 5}
```

The client side is a tool you define, for instance `run_command`, with a description and an `input_schema` of type `object` whose string property `command` is listed as required. Place the two definitions side by side in the request's `tools` list.